**Making room for more workspaces**

An organization that creates one Claude workspace per team or per environment can eventually run short of slots. Archiving workspaces that are no longer used frees room, because archived ones aren't counted. The trade-off is that archiving can't be reversed and the API keys inside the workspace are all revoked, so the name deserves a second look first. The ceiling in question is the Claude Console organization's limit of 100 workspaces.